Output controls, in the context of Claude's on-demand compaction beta (`compact-2026-09-04`), are three settings that the API rejects on a summarization request: `stop_sequences`, `output_config.format`, and `tool_choice` when its type is `any` or `tool`. The Claude SDK tool runner strips them from the compaction request it sends and restores them on the requests that follow, so ordinary turns keep their configuration. If one of the three nevertheless triggers a 400 error on the runner's compaction request, upgrade to the latest version of your SDK.